**Need example wording that gets Claude to edit code, not review it.**

Write an order, not a question. With Claude's latest models (Claude 4.6 and later among them), this phrasing is the less effective one, because Claude will only suggest:

```text
Can you suggest some changes to improve this function?
```

Either of these is more effective and leads Claude to make the changes:

```text
Change this function to improve its performance.
```

```text
Make these edits to the authentication flow.
```

The difference lies in what is literally requested. The first prompt asks for suggestions, while the other two name an action to perform on the code. Since these models are trained for precise instruction following, start your request with the operation you want carried out.